**I'm new to evals. Once my agent can answer one question, how do I score a whole batch and get a single number?**

The Claude Cookbook's agentic search harness (Python, Messages API) loops over the questions. `sample()` runs the agent loop on one problem, `grade_response()` has a fixed judge model score the answer, and each result becomes a pandas row. Mean F1 is the headline number.

```python
rows = []
for q in SAMPLE_QUESTIONS:
    r = sample(q["problem"])
    g = grade_response(client, GRADER_MODEL, q, r["text"])
    rows.append(
        {
            "id": q["example_id"],
            "tool_calls": r["tool_calls"],
            "in_tokens": r["usage"]["input_tokens"],
            "out_tokens": r["usage"]["output_tokens"],
            "f1": g["f1"],
            "answer": g["extracted_answer"][:60],
        }
    )
df = pd.DataFrame(rows)
print(f"\nMean F1: {df['f1'].mean():.2f}")
```

`grade_response` and `SAMPLE_QUESTIONS` come from the notebook's `utils.agentic_search` helper module, and `GRADER_MODEL` is `"claude-opus-4-6"`.